AI Fluency for Scientists (beta), a Claude Academy course, names data as one way AI can transform scientific work. According to the course, AI can reconcile different kinds of data, handle huge amounts of it, and work with data that is unorganized, unclean or qualitative. This matters because many research questions span data kept in separate places, and joining it by hand is possible but slow enough that those questions often go unanswered.